A nonprofit's finance director added a temporary hire at month-end, yet the books still took just as many days to finish. She asks what actually sets the shortest possible time. According to the close-management skill in Anthropic's finance plugin, the critical path determines the minimum close duration. The critical path is the chain of steps that follow one after another, and the skill gives this as the typical one:

```
Cash/AP/AR entries → Subledger reconciliations → Balance sheet recs →
  Tax provision → Draft financials → Management review → Hard close
```

AP and AR are accounts payable and accounts receivable, "recs" are reconciliations, and the hard close is the finalizing of the financial statements. Because this chain sets the minimum, she compares her own close against the seven steps to see where the days go. The skill presents this path as typical rather than universal.